**Troubleshooting: Claude read content that should have been blocked by its sensitivity label**

This entry covers sensitivity label blocking, the Enterprise beta that keeps Claude away from content with chosen Microsoft Purview labels in the Microsoft 365 connector and in Claude for Excel, PowerPoint, Word, and Outlook.

*The list changed recently.* Changes usually reach the connector within 30 minutes, and an add-in may need to be reloaded or reopened.

*The text appears in an older chat.* Once a change takes effect, Claude can't open newly blocked content, but anything it had already read remains in existing chats.

*The item carries a sublabel.* Blocking a parent label leaves its sublabels unblocked. Select each one, and return when new sublabels are created, since they aren't added automatically.

*Another organization's tenant labeled it.* Content labeled by a different Microsoft Entra tenant has that tenant's labels, which your list doesn't match.

*Microsoft reported no label.* The connector can block only a label that Microsoft reports. For files, have the Microsoft 365 admin turn on co-authoring for files with sensitivity labels and PDF support, plus video support if you label videos. Without these, SharePoint may report no label and Claude can read the file. For mail, each label's scope in Purview must include emails. Multi-Geo tenants need this command run in each geo location:

```powershell
Set-SPOTenant -EnableAIPIntegration $true
```

*The add-in couldn't load the list.* Normally an add-in shows a message in its pane and doesn't work with an open document, email, or draft whose label is blocked or can't be checked. When it can't load your organization's list, Claude may read and work with blocked content until loading succeeds.